**Q: `Proxy program not found` in Claude Desktop on Linux. The program is installed. Fix?**

This error concerns the program named in the `ProxyCommand` of your SSH config, and it can also appear as `Install <host>’s proxy program, or fix its path`. On macOS and Linux, either of two changes fixes it:

* Write the program's full path in the `ProxyCommand`.
* Export a `PATH` that includes the program's folder.

For the second option, put the export in a shell startup file such as `~/.zshrc`, then quit and reopen Claude Desktop. A `ProxyCommand` can work in your terminal and still fail in Desktop when your login shell doesn't export a needed variable at the time Desktop starts.